Sam, a desktop engineer at a hotel chain, is asked whether an employee could pull a Microsoft Graph token out of their Claude client and reuse it in a script.

With the Microsoft 365 connector for Claude on a work or school account, the client never holds that token. The connector authenticates with OAuth 2.0 On-Behalf-Of (OBO), a delegated flow in two stages. First, the user authenticates and obtains an access token for the connector's MCP server. The public client uses Proof Key for Code Exchange (PKCE) to prevent authorization code interception. Second, the MCP server exchanges that token for Microsoft Graph API access using confidential client credentials.

Only the MCP server can access and use the OBO tokens; neither the user nor their Claude client can. Access and refresh tokens are encrypted while cached by the Claude backend, and users never share Microsoft passwords with Anthropic.